Rafael, a platform engineer, wants credentials masked for commands running in Claude Code's sandbox. One environment value is structured, another is a JWT, and his AWS calls carry signatures. He adds masking options to the repository's project settings, and nothing changes.

Claude Code 2.1.224 added sandbox credential-masking options for each of these cases:

- `extract` and `onExtractNoMatch` handle structured env values.
- `decode: "jwt"` with `maskClaims` provides JWT-aware masking.
- `awsPairs` and `sigv4` handle AWS SigV4 re-signing.

Two conditions apply. The options need `network.tlsTerminate`, and they are honored only from user, managed or `--settings` settings. The second condition explains Rafael's result, because project settings are not on that list. He should move the options into one of the three accepted places and make sure that `network.tlsTerminate` is configured.